Two signals deserve attention in a Claude product that enforces a limit on end customers. One is a reply that goes past the limit, which the builder should be watching for. The other is a person who repeatedly attempts to circumvent it, and that person should be throttled or blocked. Both belong to monitoring the limit, a guardrail that helps an offering stay non-promptable.